**Begin with a short date range**

Before a new reporting script requests weeks of Claude API usage or costs, try it on a narrow window such as a single day. While planning, also think through what data retention your use case requires. Both steps are recommended for integrations with Anthropic's Usage & Cost Admin API, whether they call `usage_report/messages` or `cost_report`.